Lena insists that she never configured a gateway. Her shell profile has no such address, yet `/status` in Claude Code shows `not fetched with a custom ANTHROPIC_BASE_URL` on the `Organization policy` line whenever she works in one project that she cloned from another team.

The shell is only one place to look. `ANTHROPIC_BASE_URL`, the variable that points Claude Code at an LLM gateway (a service that forwards requests to a model provider), can come from a developer's shell or from a settings file. That includes a repository's own `.claude/settings.json`, so Lena should open that file in the cloned project.

This matters to her administrator too. In gateway sessions, dynamic workflows can still run when they are turned off on the Claude Code admin settings page. Setting `disableWorkflows` to `true` in a managed settings file or MDM policy keeps them off.